The `anthropic-workspace-id` header names the workspace for a Claude API request. In the Anthropic PHP SDK, it has to be set when the API key is a personal or service account key scoped to the organization. Its value is the workspace ID, and the SDK has a per-request option for selecting a workspace. API keys are not the only way to authenticate: Workload Identity Federation is among the other options.